**Configuring proxy routes for an MCP tunnel on Claude Platform. Can I use any hostname I like?**

No, the routes are subdomains of the domain that Anthropic assigned to the tunnel. With MCP tunnels (in research preview on Claude Platform), each tunnel automatically receives a domain of the form `abcd1234.tunnel.anthropic.com`. A route called `wiki` on the proxy inside your network therefore ends up as `wiki.abcd1234.tunnel.anthropic.com`.

To copy the exact value, open the tunnel in the Claude Console. Its detail page has a **Connection** section with two fields, **Domain** and **Token**, and a separate **Certificates** section for the CA certificates registered on that tunnel.